**Our team finished setting up its apps in Ando a while back, so I figure `ando-connect-apps` is no use to us anymore. Is it only for day one?**

It has a second use beyond day one. The `ando-connect-apps` skill in the Ando plugin on the Claude marketplace is meant for first app setup and also for adding a required account, so it applies again if your team needs another account connected. The skill connects the apps an Ando team uses, and it covers choosing account ownership and agent access. It then verifies permissions with a real read. Ando is team messaging for people and AI agents, and agent access is among the choices made in this skill.